A solar-installation quoting service has a busy workspace for customer chat and a quiet one for weekly summaries, both on the company's own encryption key. A product manager asks how quickly the team would hear that the key was disabled.

The answer depends on traffic. For organization webhooks (beta, Claude API), the usual times assume that each workspace using the customer-managed key gets about one Messages API request a minute:

- `external_key.failed` usually comes within 30 minutes of someone disabling the key or removing Anthropic's access. Requests might still be succeeding when it arrives.
- `external_key.recovered` usually comes about 30 minutes after the key works again.

With less traffic, both events take longer. The quiet workspace falls short of that request rate, so the team can't count on those figures.